`required` is the array in a Claude API tool's `input_schema` that separates mandatory parameters from optional ones. A parameter named in it must be supplied, and a parameter left out of it is optional. In this `get_weather` schema, `location` is mandatory and `unit` is optional:

```json
"input_schema": {
  "type": "object",
  "properties": {
    "location": {"type": "string", "description": "City and state, e.g., San Francisco, CA"},
    "unit": {"type": "string", "enum": ["celsius", "fahrenheit"], "description": "Temperature unit"}
  },
  "required": ["location"]
}
```

Only parameters that are truly needed belong in the array. The others should be optional and have defaults.